**Clarifying questions in the Claude Agent SDK**

Some tasks have more than one valid approach. A request to write up an analysis could end in a brief overview or a full explanation, and only the user knows which one is wanted. When Claude, running in the Claude Agent SDK, needs more direction on such a task, it calls a tool named `AskUserQuestion`. The tool's input holds Claude's questions in multiple-choice form. The application shows them to the user and sends the selections back.

These questions arrive through the callback that also receives tool approval requests: `canUseTool` in TypeScript, `can_use_tool` in Python. An `AskUserQuestion` call triggers that callback with the tool name set to `AskUserQuestion`. Support for clarifying questions therefore begins with passing the callback in the query options.

The input that the callback receives contains a `questions` array:

```json
{
  "questions": [
    {
      "question": "How should I format the output?",
      "header": "Format",
      "options": [
        { "label": "Summary", "description": "Brief overview of key points" },
        { "label": "Detailed", "description": "Full explanation with examples" }
      ],
      "multiSelect": false
    }
  ]
}
```

Every entry has four fields. The `question` field is the full text to display, `header` is a short label, `options` lists the choices, and `multiSelect` says whether more than one selection is allowed. The `options` array holds 2 to 4 choices, and each choice has a `label` and a `description`. In the TypeScript SDK an option can also carry an optional `preview` field.